**`user-added`, `user-removed` and `connection-change`**

`user-added`, `user-removed` and `connection-change` are the three events that the Zoom plugin's complete Zoom Video SDK for Web example, in Anthropic's knowledge-work-plugins repository, handles in addition to `peer-video-state-change`. On `user-added` it creates a UI container for the new participant. On `user-removed` it cleans up, indexing into the payload because it is an array. On `connection-change` it reads `payload.state`.

```javascript
client.on('user-added', (payload) => {
  // Create UI container for new user
});
client.on('user-removed', (payload) => {
  stream.detachVideo(payload[0].userId);
});
client.on('connection-change', (payload) => {
  console.log('Connection state:', payload.state);
});
```